The self-hosted worker in Claude Managed Agents (beta) claims work items from an environment's work queue, and its credential varies by platform. The environment service key, `ANTHROPIC_ENVIRONMENT_KEY`, is what normally authorizes polling that queue. When Managed Agents is used through a cloud platform, the worker authenticates with the platform's own credentials instead. Those cloud credentials need protecting from the agent's activity, so run tool calls in a place where they cannot reach them.